# Briefing: What Different Litigators Get From the litigation-legal Setup Interview

**Subject.** `/cold-start-interview` is the setup skill of the litigation-legal plugin in anthropics/claude-for-legal. It branches on the user's role and on the side the user represents.

**In-house counsel** hold many matters simultaneously, mostly run by outside firms, and prepare status rollups and board memos. The role `in-house` runs Pillars 1–3, the In-house path, and leaves out the firm-associate and solo sections.

**Firm associates and paralegals** work one or a few matters in depth, drafting briefs and handling discovery, deposition prep and document review. The role `firm-associate` runs Parts A–D, which include case theory and seed briefs. Questions on the in-house portfolio, outside counsel, board memos and solo economics are skipped.

**Solo and small-firm lawyers** intake, triage, advise and draft without a partner above them, paid by contingency or retainer. The role `solo` runs two paths: Sections S1–S3 on caseload, client expectations, economics and office management, then Parts A–D, because these lawyers still write briefs and work cases. The skill forbids the In-house path for them, calling reserves, ASC 450, board memos and settlement-authority ladders up to a general counsel "not the right frame for a solo practice."

**Anyone else** selects `other`, describes the work in one sentence and is placed on the closest branch.

**How side interacts with role.** Defense framing centers risk calibration on exposure, settlement authority and insurance coverage, with exposure tendered to insurance where applicable. Reserves enter only for in-house users. Demand letters are received and triaged, and discovery means responding, asserting privilege and narrowing. Where a user represents both sides or the side varies, the interview captures the default, and `matter-intake`, `chronology`, `claim-chart`, `demand-draft` and `subpoena-triage` ask per matter when the side changes the output.